Batch data retention in Claude's Message Batches API covers what a developer sends and what Claude returns, and it lasts for a maximum of 29 days. The starting point is the creation of the batch, recorded as `created_at`. The time at which processing ended, recorded as `ended_at`, plays no part in the count. Once 29 days have gone by since creation, the batch's results can no longer be downloaded.